`wimse` replaces `https` at the front of the deployment's issuer URL, and `/issuers/default/agent/` plus the agent ID is appended. The result is the `sub` of a workload authorization grant from self-hosted Claude Managed Agents; `default` gives way to the agent's tenant ID if the operator supplies one. In Keycloak, this value is entered as **User ID**, with the agent ID as **Username**, when the provider is linked on the user's **Identity provider links** tab.